**In Python I call Claude, pull out the text, run it through a JSON parser and then check every key by hand. Is there a cleaner route for structured outputs?**

Use `client.messages.parse()`, the method the Anthropic Python SDK recommends for JSON outputs, the structured outputs feature that makes Claude's reply follow your schema. Declare the fields on a Pydantic class, pass the class as `output_format`, and take the finished object from `response.parsed_output`.

```python
from pydantic import BaseModel
# ...

class ContactInfo(BaseModel):
    name: str
    email: str
    plan_interest: str
    demo_requested: bool

client = Anthropic()

response = client.messages.parse(
    model="claude-opus-5-6",
    max_tokens=1024,
    messages=[
        {
            "role": "user",
            "content": "Extract the key information from this email: John Smith (john@example.com) is interested in our Enterprise plan and wants to schedule a demo for next Tuesday at 2pm.",
        }
    ],
    output_format=ContactInfo,
)

print(response.parsed_output)
```

The SDK validates and parses the reply, so you receive a `ContactInfo` instance.